**One shared request builder, two credentials**

A helper function that fills in the same billing settings for every Claude API call can break under Claude Platform linked billing, which is in beta. If it sets `bill_to: "self"`, or names a user profile belonging to someone else, while the call authenticates with a customer's access token, the result is a `400 invalid_request_error` carrying no error code. Self-paid calls belong on your operator service account. On token-authenticated calls, the helper may name that customer's own profile or skip `anthropic-user-profile-id` entirely, since a customer's access token doesn't need that header.